A travel planner streams tool arguments as they are generated, and occasionally the whole loop throws halfway through a turn. In the Claude TypeScript SDK, the streaming tool runner (`client.beta.messages.toolRunner` with `stream: true`) rejects the `for await` loop when tool-input JSON cannot be parsed at all.

Wrap the loop in try/catch, rethrow API errors, and re-issue the turn with a cap on consecutive failures. A consumed runner cannot be iterated again, so build a new one from `runner.params`, which holds the conversation so far. This sketch shows only the retry; `stop_reason` checks belong after `finalMessage()`.

```typescript
for (let attempt = 0; ; attempt++) {
  try {
    for await (const messageStream of runner) {
      const message = await messageStream.finalMessage();
      attempt = 0;
      // check message.stop_reason here
    }
    break;
  } catch (err) {
    if (err instanceof Anthropic.APIError || attempt >= 2) throw err;
    runner = client.beta.messages.toolRunner({ ...runner.params });
  }
}
```

Declare `runner` with `let` so that it can be replaced.